**How to take a vendor invoice from upload to payment with the Melio plugin for Claude**

These steps assume that a Melio account is already connected to Claude through the Melio plugin.

1. **Create the bill.** Upload the vendor's invoice as a PDF or as an image, and the plugin uses it to create a bill. You can also add a bill directly in the conversation without an upload.

2. **Correct the records.** If a bill or a vendor needs to be added or changed, make the update in the same chat.

3. **Check what already exists.** Look up bills and payments by vendor, amount, status, or date. You can also ask for totals over a time period that you choose. The results come back as cards in the chat, where you can review the details.

4. **Set how the vendor is paid.** The plugin lets you set up how each of your vendors receives payments.

5. **Line up the payment.** Choose a single payment, or pay several bills at once across vendors. Claude prepares each payment for you.

6. **Confirm in Melio.** Review and confirm each prepared payment in Melio. No money moves before you have done so.

7. **Handle approvals.** For payments that are pending approval, open them in Melio and approve or decline them there.